DynamoDB, DocumentDB, Keyspaces, Neptune, and Timestream appear together with Aurora PostgreSQL/MySQL, Aurora DSQL, RDS, and Oracle Database@AWS in the description of a single Claude marketplace plugin. They are given as database services that the plugin's skills can help a user select and operate on AWS. The plugin that names them is AWS Core.